**An attempt that errored and was billed anyway**

Some eval attempts fail after they have already incurred usage, and a cost tally that skips them comes out too low. For a hill-climbing loop on a Claude-powered app with cost as a guardrail, their billed usage is taken from `errors.jsonl` and added to the totals from the `results.jsonl` files. The result is cumulative spend, which is measured against the agreed ceiling each round. Going over requires the user's approval beforehand, and a held-out test score that is plainly still rising warrants an offer of more rounds.